**Okta login problems that an admin should escalate for Claude**

Suppose people in a Claude Enterprise plan or Console organization with SCIM see out-of-seats errors while contracted seats remain, or stay locked out although the Okta SCIM and SSO attributes appear the same. An admin might also want to know which email Claude stored for someone at provisioning, or need rogue free organizations and wrong-email ghost accounts cleared. In each case, gather attribute mapping screenshots, the email of the person affected and the organization's domain, and contact the Support team.